**Q: Looking for something like a `/role` or `/remove` route for Claude Enterprise members and not finding one. How are those actions addressed?**

Those actions share one Admin API path, and the HTTP method decides what happens:

```
GET    /v1/organizations/users/{user_id}   read the member
POST   /v1/organizations/users/{user_id}   change the member's role
DELETE /v1/organizations/users/{user_id}   remove the member
```

To list everyone, or to find a person by email address, call the collection: `GET /v1/organizations/users`.

Your Enterprise Admin API key needs `read:members` for the reads and `write:members` for the changes. Some limits apply: the API assigns only the `user` and `managed` roles, `managed` also needs `write:rbac_groups`, and members who hold `owner`, `membership_admin` or `primary_owner` can't be modified or removed through this API.